A garden design assistant runs on `claude-sonnet-5-6` and shows customers how it chose their plants. Testers report that the reasoning box stays empty for a stretch, and then the explanation prints. One of them refreshed the page, assuming it had frozen.

The delay is how these models stream thinking summaries on the Claude API. On Claude Opus 5.6 and Claude Sonnet 5.6, the summary arrives after the reasoning ends. A request with `thinking={"type": "adaptive", "display": "summarized"}` still delivers the summary through `thinking_delta` events, but the streaming code prints it after a pause. Switching the app to `claude-opus-5-6` would not remove the wait, since Claude Opus 5.6 has the same timing.

Thinking titles are the feature to use for showing status during that pause. They give the developer a way to tell customers that work is under way before the summary and the planting advice appear.